In Claude Code on the web (claude.ai/code), the time a person has to answer an MCP elicitation request is a shared budget. Elicitation lets a remote MCP server on specification version 2026-07-28 ask for input through a form or link during a tool call. The server should plan for 60 seconds, measured from when the tool call starts and covering every request in that call together. Since Claude can wait longer than that, the server should keep accepting an answer and its `requestState` for at least four minutes after it sends a request.